**Fixed address or parameterized address for MCP data**

Some data on a Model Context Protocol (MCP) server can always be reached at the same address. A list of all documents at `docs://documents` is an example, and a resource with such an unchanging URI is called a direct resource. Other data depends on a value that the client supplies, such as which document to return. Its URI includes a parameter, as in `docs://documents/{doc_id}`, and this kind is called a templated resource. These are the two resource types in MCP.